**Thinking block readability across Claude models**

Readability of a thinking block depends on which model wrote it and which model receives it, and it decides what happens to the Claude API prompt cache. A block that the receiving model can read, passed back unchanged, leaves the cache intact. Blocks written by Claude Fable 5.2 or Claude Mythos 5.2 can't be read by any model released earlier. When one is replayed to such a model, the API drops it on that request, and the messages cache changes from that position on.